# The results directory of a Claude Security plugin scan

After the Claude Security plugin scans code in a Claude Code session, its output sits in a timestamped directory named `CLAUDE-SECURITY-<timestamp>/`, located in the folder where Claude Code was started. Creating this directory is the only change a scan makes to the checkout.

Three files present the same findings for different readers. `CLAUDE-SECURITY-RESULTS.md` is the report: each finding has an ID such as `F1`, along with its impact, exploit scenario, severity, confidence, and recommendation. `CLAUDE-SECURITY-RESULTS.jsonl` is the machine-readable version, with one JSON object per line. `CLAUDE-SECURITY-RESULTS.sarif` is a log in the SARIF 2.1.0 standard format, which GitHub code scanning and other SARIF-reading tools accept. The scan files findings under their CWE weakness categories.

A fourth file describes the run itself. The *revision stamp*, `CLAUDE-SECURITY-REVISION-<commit>.json`, records four things:

- the commit that was scanned
- the scan effort, meaning how deep the scan went
- whether the scanned tree included uncommitted changes
- how thoroughly the run was verified

Full scans also work in directories without version control. There is no commit to name in that case, so the stamp uses `UNVERSIONED` instead.

The directory ships with its own `.gitignore`, which stops a stray `git add` from pulling a report into a commit. That protection has a limit: some packaging and deploy tools don't read the file, so report directories should be moved out while a project is packaged or deployed. Anyone who does want a report preserved in history as an audit trail deletes that single `.gitignore` file and commits the directory.